`ZOOM_SECRET_TOKEN` is a `.env` key for Zoom Team Chat apps that is used for event/webhook signature verification. The Team Chat environment variable reference of the partner-built Zoom plugin, part of Anthropic's knowledge-work-plugins repository, marks it as recommended. Its value is found in Zoom Marketplace under Event Subscriptions -> Secret Token.

```
ZOOM_SECRET_TOKEN
```